**Faraday connector tools, compared by verb**

The Faraday connector in the Claude marketplace lets Claude operate an account on Faraday, a customer context platform. Its listing sorts tools into two classes by name pattern.

| Class | Name patterns | Effect |
|---|---|---|
| Read | `list_*`, `get_*` | Return configuration and statistics |
| Write | `create_*`, `update_*`, `delete_*` | Change the user's Faraday account |

For catalog and configuration reads, the result is field metadata and counts, not raw consumer records.

**Create tools.** These match the `create_*` write pattern, so they change the account. They include:

```
create_account
create_attribute
create_cohort
create_connection
create_dataset
create_market_opportunity_analysis
create_outcome
create_persona_set
create_place
create_recommender
create_scope
create_stream
create_target
create_trait
create_upload
create_use_case
create_webhook_endpoint
```

**Delete tools.** Three named tools match the `delete_*` write pattern: `delete_resource`, `delete_upload` and `delete_webhook_endpoint`. Two of them share a noun with a create tool. `delete_upload` corresponds in name to `create_upload`, and `delete_webhook_endpoint` corresponds to `create_webhook_endpoint`.

**Archive tools.** The connector also offers `archive_resource` and `archive_use_case`. The second shares its noun with `create_use_case`.

**Other named tools.** `force_update_resource` appears among the connector's tools as well. `get_account` fits the `get_*` pattern, which places it with the read tools that return configuration and statistics.

Comparing the nouns shows that three named tools end in `_resource`, each with a different verb: `archive_resource`, `delete_resource` and `force_update_resource`. The noun "account" appears on both sides of the read and write division, in `get_account` and `create_account`.